A 400 error that appears right after an executor moves from Claude Opus 5.5 to Claude Fable 5.2 can come from an advisor that was left unchanged. An advisor such as Claude Opus 5.5 or Claude Fable 5.1 was valid beside the old executor, which allows several. The new executor rejects every advisor except Claude Fable 5.2 and Claude Mythos 5.2. The fix lies in the beta advisor tool, through which the executor model gets advice from a second model: give its `model` the value `claude-mythos-5-2` or `claude-fable-5-2`.